**Q: What `budget_tokens` value should I give Claude Opus 4.6 for thinking? I'm copying my config from an older model.**

Leave `budget_tokens` out. On Claude Opus 4.6, manual thinking, meaning `type: "enabled"` together with `budget_tokens`, is deprecated. The recommended setting for this model is adaptive thinking. Put this field in your Claude API request body:

```json
{
  "thinking": {"type": "adaptive"}
}
```

If you used the budget to control how deeply the model thinks, the effort parameter now does that job. Effort replaces `budget_tokens` for controlling thinking depth on new models. Since February 5, 2026, the day Claude Opus 4.6 launched, effort supports that model and needs no beta header.